When an MCP server on the Streamable HTTP transport receives a correctly wrapped Base64 header value, it decodes first and validates second. Validation works on the decoded string, so the encoded text `SGVsbG8=`, sent as `=?base64?SGVsbG8=?=`, is checked as `"Hello"`. This behavior is the "Valid Base64" conformance test case in SEP-2243, the Model Context Protocol proposal on HTTP header standardization that was created on 2026-02-04 and has reached Final status. Later protocol changes appear in the current specification rather than in the SEP's design.